**I want AI to group my participants by when they signed up, but my file has no signup dates. Will that be a problem?**

It was in the data analysis example from Claude Academy's Claude 101 course. Rio, a program director, asked the AI to look at his attendance and employment data based on when participants enrolled, which is cohort analysis. He learned that the AI needed enrollment dates in the data to do it. Without them, it tried to infer the dates, which he didn't want, so he made a note to cross-reference those results later. For your analysis, include the signup dates in the data, and cross-check any results that rest on inferred dates.